`Timeout` is the Anthropic C# SDK option that replaces the default request timeout for Claude API calls. It takes a `TimeSpan`. This client uses 42 seconds:

```csharp
using System;
using Anthropic;

AnthropicClient client = new() { Timeout = TimeSpan.FromSeconds(42) };
```

The option can also be applied to a single method call with `WithOptions`, where `parameters` is a `MessageCreateParams` instance:

```csharp
var message = await client
    .WithOptions(options =>
        options with { Timeout = TimeSpan.FromSeconds(42) }
    )
    .Messages.Create(parameters);
```